**Q: Our wiki is full of old runbooks. If I use `/runbook` from Anthropic's Operations plugin, it'll always start from a blank page and we'll end up with duplicates, won't we?**

Not if a knowledge base connector is connected. The skill refers to that kind of tool with the placeholder `~~knowledge base`, and when one is available it gives Claude two instructions. One is to search for existing runbooks to update rather than create one from scratch. The other is to publish the completed runbook to your ops wiki. Both depend on the connector being present. Without connectors, the plugin's commands work standalone from the context and details you provide. The skill points to CONNECTORS.md for checking which tools are connected.